**`storage_read` and `db_query` as naming models**

`storage_read` and `db_query` show the naming style recommended for custom tools in Claude Managed Agents (beta): the resource comes first, as a prefix, and the operation follows. Use this namespacing when your tools span multiple services or resources. The prefix tells Claude which resource a tool acts on, so tool selection stays unambiguous as your library of tools gets larger.